In a project where the discovered PSR-18 HTTP client buffers responses, Claude API stream events reach the Anthropic PHP SDK's `foreach` loop in a single batch. Installing Guzzle for auto-discovery is one fix. The alternative is to build a streaming-capable PSR-18 client and pass it in:

```php
use Anthropic\RequestOptions;
use GuzzleHttp\Client as GuzzleClient;

$myStreamingClient = new GuzzleClient(['stream' => true]);
$client = new Client(
    requestOptions: RequestOptions::with(streamingTransporter: $myStreamingClient),
);
```

The request option that receives the object is `streamingTransporter`.